A reasoning task with JSON output is a request where Claude Sonnet 5.5 must work through a few steps and then return the result as JSON. Summing numbers found in a document, applying a rule to a case, and putting items in ranked order all qualify. Claude Sonnet 5.5 often answers these without thinking first, most noticeably when effort (the main control for how much the model thinks) is `low` or `medium`. The fix differs by request style, so first establish whether the JSON comes from the Claude API's structured outputs feature or from an instruction in the prompt.